Having switched on server-side fallback with the value `"default"`, the author of a penetration-test report formatter removed all handling of declined requests from the code. The assumption was that the Claude API would always find another model to answer. A week later an unhandled refusal produced a blank report.

Server-side fallback, which retries a declined request on another model, has two gaps to plan for. First, it excludes certain refusal categories and never retries them. Second, under `"default"` routing, some categories have no recommended model. In either case the refusal is returned to the caller.

The formatter therefore still needs a check of `stop_reason` for `refusal`. Reading `stop_details.category` shows which category applied. Anthropic's refusal categories reference says which ones server-side fallback never retries and what to do instead, and a manual retry on another model is right only if the category allows it.